A calendar, a drive, assigned CRM accounts and staging deploys all sit behind one person's login. If that person has connected such a tool to their Claude account, Claude can reach it when they make a request in a Slack channel. Anthropic puts the rule this way: "If you have connected it to your Claude account, you can access it in the channel." This is how personal connectors work in Claude Tag (beta).